**I'm new to the Claude API. Why are all my `thinking` blocks blank on Claude Opus 5.5?**

*I was told the model writes little status notes before it calls tools, but the `thinking` field comes back as an empty string.*

You're seeing the default. Those status notes are progress updates, a beta feature, and they arrive as `thinking` blocks. The thinking `display` setting controls which text the API returns in such blocks. On models that support progress updates, Claude Opus 5.5 included, `display` defaults to `"omitted"`, and that value leaves update blocks empty.

To read the notes, change the setting. With `display: "updates"` plus the `thinking-display-updates-2026-08-18` beta, each `thinking` block that contains text is a progress update.